**We're about to set up our first team agent. What should be settled before we create it, going by Anthropic's Asana write-up?**

The September 29, 2026 article gives three pieces of advice. First, define the role before the agent exists: consider which jobs agents could do on the team, then write down its purpose, instructions, and the specific jobs it owns, as you would for a new hire's first quarter. Second, scope its access by deciding which projects and documents it can read, which applications it can reach, and which actions it can take. Third, name users and admins separately. Many people can work with the agent, but only a small, named group should govern what it can access and how it behaves.